**Three steps from a long transcript to a single summary message**

Compacting a conversation means turning it into plain text, having a model summarize that text, and substituting the summary for the old messages. In this Python excerpt, `transcript` is the rendered text, `client` the API client and `model` the model name:

```python
resp = client.messages.create(
    model=model,
    max_tokens=1024,
    messages=[
        {
            "role": "user",
            "content": (
                "Summarize the following agent transcript, preserving key "
                "decisions, facts learned, and open threads. Be concise.\n\n"
                f"<transcript>\n{transcript}\n</transcript>"
            ),
        }
    ],
)
summary = resp.content[0].text
return [{"role": "user", "content": f"[conversation summary]\n{summary}"}]
```

Only the summary appears in the new list. These lines close a minimal sample of about 25 lines, offered beside the robust compaction in Anthropic's first-party API: the Claude Cookbook's (March 20, 2026) `demo_compact(client, messages: list[dict], model: str) -> list[dict]`.